Late on a Friday, Mei opens her GitHub pull request and finds three comments from Claude, marked with a red, a yellow and a purple circle. She has time to fix only what really matters before merging and wants to know which is which.

These markers are the severity levels of Code Review for Claude Code, a feature of Team and Enterprise plans (not available with zero data retention enabled). Every finding carries one of three:

- 🔴 Normal: a bug that should be fixed before merging.
- 🟡 Nit: a minor issue, worth fixing but not blocking.
- 🟣 Pre-existing: a bug that exists in the codebase but wasn't introduced by this pull request.

Mei should fix the red finding first. The yellow one doesn't block her merge, and the purple one points to a bug that was there before her change.